**`forceLoginMethod` and `forceLoginGatewayUrl`**

`forceLoginMethod` is a Claude Code setting that restricts login to claude.ai, Claude Console, or a cloud gateway. Its scope is `Any file`, so user, project, local, and managed settings accept it. `forceLoginGatewayUrl` sets the gateway URL that the login screen connects to. That key has the narrower scope `User or managed`, limiting it to `~/.claude/settings.json` and the settings an organization deploys.